**Q: My C++ bot joins Zoom meetings on Linux. How do I start receiving the meeting's audio?**

A: With the Zoom Meeting SDK for Linux, you subscribe to raw audio after the bot has joined. The Linux Meeting SDK guide in the Zoom plugin for Claude (in `anthropics/knowledge-work-plugins`) does it in four steps. Include `rawdata/rawdata_audio_helper_interface.h`, subclass `IZoomSDKAudioRawDataDelegate`, get an `IZoomSDKAudioRawDataHelper*` from `GetAudioRawdataHelper()`, and pass an instance of your subclass to `subscribe`. The delegate is the object whose callbacks receive the audio.

```cpp
#include "rawdata/rawdata_audio_helper_interface.h"

class ZoomSDKAudioRawData : public IZoomSDKAudioRawDataDelegate {
public:
    void onMixedAudioRawDataReceived(AudioRawData* data) override {
        pcmFile.write((char*)data->GetBuffer(), data->GetBufferLen());
    }
    void onOneWayAudioRawDataReceived(AudioRawData* data, uint32_t node_id) override {}
};

// Subscribe after joining
IZoomSDKAudioRawDataHelper* audioHelper = GetAudioRawdataHelper();
audioHelper->subscribe(new ZoomSDKAudioRawData());
```